Status change events for Enterprise Frontier Safeguards (EFS) let a platform check a customer sooner, but they don't cover every change. After subscribing, the platform still retrieves each customer's user profile on a schedule and reads `programs.efs` (C#, Go: `Programs.Efs`). The schedule matters because Anthropic can withdraw a customer's EFS approval and then refuse that customer's requests in a workspace with EFS on. Regular checks reveal a withdrawal earlier than failed requests would.